**One big JSON array of all requests, or something else? This is for `prefix_diff.py`.**

Use JSON Lines, split by conversation. For preserved-thinking captures on the Claude API, each conversation gets its own `.jsonl` file, and each line in that file holds one complete request body, in send order. A chat that made six requests becomes a six-line file. Preserved thinking is the check, on models such as Claude Fable 5.2, that ties each `thinking` block to the conversation before it. The diff script takes one conversation file and compares each pair of consecutive requests to find edits to earlier content:

```text
python3 shared/preserved-thinking-migration/prefix_diff.py captures/conversation-0001.jsonl
```